**`Ctrl+E` used to show everything in Claude Code's transcript viewer. I switched to fullscreen rendering and it stopped. Did I break my keybindings?**

Your keybindings are probably fine. In the transcript viewer, which `Ctrl+O` opens, `Ctrl+E` toggles showing all content, but that function is available only in the classic renderer. Fullscreen rendering doesn't offer it, which explains why it disappeared when you switched. To confirm which renderer is active, run `/tui` with no argument.

If you use the classic renderer and would prefer a different key for this toggle, you can rebind it through the `transcript:toggleShowAll` action.